The final quiz of AI Fluency for pK–12 Educators, a course on Claude Academy, goes back over the course's foundational ideas. It revisits the meaning of the term AI Fluency, and it asks about the places where generative AI falls short. Both topics appear among the quiz's 8 questions, alongside classroom scenarios and student data protection.